**Three objects, three responsibilities: agent, vault and session in Claude Managed Agents**

An agent in Claude Managed Agents (beta) is a persistent definition of model, system prompt and tools. It is created once and referenced by ID afterward. When it declares an MCP server, it gives a name and a URL and carries no authentication. The secret goes into a vault, a separate store of MCP credentials. In the PHP SDK the order is fixed by the IDs each step needs: `$client->beta->vaults->create` makes the vault, `$client->beta->vaults->credentials->create` places a credential in it, and the vault's ID is then listed in `vaultIDs` on `$client->beta->sessions->create`.

The session is also where a GitHub repository enters. The agent holds no repository. The session's `resources` array does, through an entry of type `github_repository`:

```php
$session = $client->beta->sessions->create(
    agent: $agent->id,
    environmentID: $environment->id,
    asyncTools: ['type' => 'enabled'],
    vaultIDs: [$vault->id],
    resources: [
        [
            'type' => 'github_repository',
            'url' => 'https://github.com/org/repo',
            'mount_path' => '/workspace/repo',
            'authorization_token' => 'ghp_your_github_token',
        ],
    ],
);
```

Two GitHub secrets appear in this call, and they travel by different routes. The credential for the GitHub MCP server arrives indirectly, inside the vault named in `vaultIDs`. The token for the mount is written directly on the resource entry as `authorization_token`, alongside `url` (which repository) and `mount_path` (where it is mounted).

Because repository and vault are both session arguments, one stored `$agent->id` can start sessions with different repositories and different vaults. The code above needs PHP SDK 1.0.0 or later.